**API version `2023-06-01` as the place for non-default sampling**

`2023-06-01` is the Claude API version that a request can stay on when it depends on a non-default `temperature`, `top_p` or `top_k`, for example a lowered `temperature` on Claude Sonnet 4.6. Version `2026-10-21` rejects all three parameters with a 400 error and provides no other setting with the same effect. The only alternative to staying on `2023-06-01` is to stop sending the parameter and accept default sampling.